A university lab's research coordinator sent a request to take a service account out of the organization's default workspace. The response was 200, so she assumed the job was done, but the account is still a member there.

This is how Remove Workspace From Service Account behaves in the Claude API's beta organization API. When `DELETE /v1/organizations/service_accounts/{service_account_id}/workspaces/{workspace_id}` targets the implicit default-workspace membership, the one a service account holds without an explicit membership row, the call answers 200 but is a no-op. The membership persists, and sending the request again will not change that.

For the default workspace, then, a 200 status does not show that the account left. Her credentials were not the cause: the endpoint requires an OAuth access token with the `org:admin` scope, does not accept Admin API keys, and accepted her request.